**Q: We have staging and production workspaces for Claude Models on Google Cloud (Anthropic managed). I put our encryption key on production. Staging gets the access records too, right?**

Not from that attachment. On Claude Models on Google Cloud (Anthropic managed), attaching a customer-managed encryption key (CMEK) turns on Access Transparency, the record of Anthropic personnel viewing your covered content, only for the workspace that receives the key. Claude Platform and Claude Platform on AWS work the same way. Workspaces without Access Transparency get no records.

One case is checked ahead of this rule. If your organization offers Enterprise Frontier Safeguards to its customers, that case applies instead of the platform rule.